**Example values returned by Get User**

In the example response of Get User, the beta Claude API endpoint `GET /v1/organizations/users/{user_id}`, the `id` field starts with the prefix `user_` and reads `user_01WxYzAbCdEfGhJkMnPqRsTu`. The `type` field is `"user"`, and `role` is `"admin"` for the sample member. The `added_at` field holds a timestamp, shown as `2024-10-30T23:58:27.427722Z`. Those four fields, excerpted from the full example, look like this:

```json
{
  "id": "user_01WxYzAbCdEfGhJkMnPqRsTu",
  "added_at": "2024-10-30T23:58:27.427722Z",
  "role": "admin",
  "type": "user"
}
```